At an insurance firm, the platform owner finds that routine email drafts and meeting recaps all run on the most capable model, even though no one chose it on purpose. The cause on Claude Enterprise is the default. Most members never touch the model picker, so whatever is preselected carries most of the usage. When the default is the most capable model at a high effort level, the organization's most expensive configuration becomes the one most of its work runs on. Two settings address this. He can set a mid-range model as the default, either organization-wide or per role, and he can cap the effort level that a role can use for its routine work. Making those changes moves more spend than most changes to spend caps, which only set the ceiling.